**Setting up OpenTelemetry just to chart Claude Code usage feels like overkill for us. Is there something lighter that still beats the built-in charts?**

Yes, the Claude Code Analytics API sits between those two options. It offers more detail than the basic Analytics dashboard in the Claude Console (`platform.claude.com/spending/claude-code`) and avoids the complexity of the OpenTelemetry integration. What you get is programmatic access to daily aggregated usage metrics for Claude Code users, which an organization can use to analyze developer productivity and build custom dashboards. It is part of the Admin API, so you need Admin API credentials, and it is available on the Claude API. On Claude Platform on AWS, use the **Usage** page in the Claude Console instead.